Months ago, an operations manager at a design agency wrote instructions for Claude and chose a model for the agency's Slack through claude.ai. Now a contractor plans to bring that workspace under Terraform, and the manager wants to know whether her choices will survive.

They will survive only if they are written into the configuration. A Slack workspace can already store Claude Tag settings, and claude.ai is one way they get there. With the Anthropic Terraform provider's `anthropic_beta_claude_tag_slack_workspace` resource, the first apply clears any stored `enabled`, `instructions`, `model`, `environment_id` and `guest_policy` that the `settings` argument leaves out.

Two details raise the stakes. The plan does not list these clearings, so reviewing it would not warn the contractor. A cleared setting becomes inherited, and its old value cannot be restored. Her instructions and model therefore belong in `settings` before anything is applied.